A `~~` placeholder is a generic tool reference, prefixed with two tilde characters, that marks a spot in a Claude Cowork plugin as requiring customization. Anthropic's create-cowork-plugin skill describes it for plugins intended to be shared outside the author's company, where an external tool may need naming by category ("project tracker") instead of by product ("Jira"):

```
create an issue in ~~project tracker
```